**Q: I'm copying Safety Cases and Safety Notices into an internal dashboard. Will conversation text come along with them, and if not, how do reviewers get it?**

The text won't come along. On Claude Platform, the `read:compliance_review_cases` scope of the beta Safety Cases API lists and reads Safety Cases and Safety Notices, and neither ever holds a message's prompt or response. A case refers to its messages by ID, as in this excerpt from a listed case:

```json
"transcripts": [
  {
    "item_id": "msg_01XFDUDYJgAACzvnptvVoYEL",
    "user_profile_id": null
  }
]
```

Reading a flagged message is a separate step, and for that the caller gets an access token. Plan for that step in your dashboard if reviewers need to see the prompt and response themselves.